**Agentic workflows on the Claude API**

An agentic workflow is a pattern in which Claude acts, looks at the result of that action, decides what to do next and keeps going. The pattern exists because of how the Claude API works: one call returns one response and nothing more. A job with several steps, where each step depends on what the previous one produced, therefore can't be automated with a single request. Chaining act, inspect, decide and continue across repeated API calls is what people are describing when they use the word "agentic" for a workflow.